**Q: I'm about to build tool use into my MCP server's sampling requests. A colleague said some of those types are on the way out. Is that true, and which ones?**

Your colleague is right. In the Model Context Protocol (MCP) schema version 2026-07-28, these five types listed under `sampling/createMessage` are marked deprecated as of protocol version 2026-07-28, under SEP-2577:

- `SamplingMessage`
- `SamplingMessageContentBlock`
- `ToolChoice`
- `ToolResultContent`
- `ToolUseContent`

Deprecated does not mean removed. All five remain in the specification for at least twelve months, and the MCP deprecated features registry tracks them. You will still find their full definitions in the 2026-07-28 schema, but twelve months is the minimum the specification commits to, so plan with that window in mind.